A restaurant booking agent gives Claude a tool that reserves tables. Its developer wants long conversations condensed but worries that including the tool in that call could trigger a duplicate reservation.

On-demand compaction, in beta on the Claude API, avoids that outcome. A request with `"compaction": {"type": "summarize"}` and the `compact-2026-09-04` header triggers a summarization call, which produces a summary instead of a reply. That call reads the tool definitions in the request, but it never runs a tool, so no table gets booked.

The summarization call takes its configuration from the request itself: the model, the system prompt, the tools, and the thinking settings. If the request names `claude-sonnet-5-6`, that model writes the summary. The developer can keep the reservation tool in the request, matching the rest of the conversation.